A hobbyist's text adventure resends the whole story so far on every move, and turns are getting slower and pricier. He wants the smallest possible change.

Prompt caching, supported on all active Claude models, lets the Claude Messages API resume from a prompt prefix it has already processed. The easiest route is automatic caching: one `cache_control` field at the top level of the request. In the Python SDK with `claude-opus-5-6`:

```python
client = anthropic.Anthropic()

response = client.messages.create(
    model="claude-opus-5-6",
    max_tokens=1024,
    cache_control={"type": "ephemeral"},
    messages=story_so_far,
)
```

Here `story_so_far` is his list of turns. The system puts the breakpoint on the last cacheable block and moves it forward as the conversation grows. The alternative is explicit cache breakpoints, where at least one `cache_control` goes on an individual content block for finer control.